Segments in OneSignal's customer engagement platform are served by three agent tools: `create_segment`, `get_segment` and `list_segments`. Templates have two, `create_template` and `get_template`, while messages have `list_messages`. For apps, an AI agent can call `list_apps` and `get_app_channel_availability`. All eight appear in the tool list of the OneSignal MCP server, a Model Context Protocol (MCP) connector in the Claude marketplace on claude.com.